An extra 19% per run bought no measurable improvement when Anthropic swapped the lead model over Claude Sonnet 5.5 subagents on its internal defect-search benchmark, run on Claude Managed Agents. The move from $139 USD to $165 USD lifted mean F1 from 0.831 to 0.833, a 0.2-point change with a 95% interval from 1.3 lower to 1.7 higher. Those two figures belong to Claude Opus 5.5 and Claude Fable 5.2. The priciest option, Claude Fable 5.1 at $172 USD, scored 0.825. The cheapest of the three orchestrators was Claude Opus 5.5.